An `error.type` of `max_workflow_runs_error` means that a dynamic workflow run in Claude Managed Agents (beta) never started, because the limit of open runs (10 by default) had been reached. The value shows up on the `workflow_run.error` event and nowhere else, so it isn't among the `result.error.type` values on `workflow_run.status_ended`. The event's `workflow_run_id` is `null`, as the server created no run.